"Why can't my session reach anything?" asks Priya, a data analyst whose IT team recently made Claude Code start through a company launcher program. She sees a line beginning `Couldn't reach the background service` and assumes her network is down.

She should read what is inside the parentheses first. Her launcher is set with Claude Code's `CLAUDE_CODE_PROCESS_WRAPPER` environment variable. When a session can't start or reach the background service (the process that hosts background sessions) because of that launcher, Claude Code reports the launcher problem as the reason inside `Couldn't reach the background service (...)`.

If the parenthesized reason describes the launcher, the variable's value is what needs repair: it must be the absolute path of an executable that ends by calling `exec "$@"`. Priya can send the full line to her IT team, since it states the cause.